When a software company first set up its privacy tooling, its lawyer listed only GDPR and CCPA as applicable. Since then, the saved assessments have started to mention student data.

The policy-monitor skill in Anthropic's privacy-legal plugin (from the claude-for-legal repository) tells Claude to raise this mismatch before proceeding. If `## Regulatory footprint` in the plugin's config says "GDPR / CCPA" but the scan of outputs surfaces protected health information (PHI), nonpublic personal information (NPI) or student data categories, the footprint is ambiguous, and Claude is to ask the user rather than continue. The wording the skill provides is:

"Your footprint doesn't list [GLBA / HIPAA / FERPA / COPPA] but this sweep is looking at outputs that involve [category]. Should this regime be added to the footprint, and is there a sectoral notice to diff against?"